# Five assumptions that fail with files on a Docker Compose stack for self-hosted Claude Managed Agents

The Files API on self-hosted Claude Managed Agents is in preview. On Docker Compose it keeps file contents in the stack's `files` volume, its file store, once `compose.config.yaml` contains:

```yaml
files:
  store: {backend: directory, directory: {path: /srv/files}}
```

**"The nightly database backup covers our files."** File contents are not in the database backup. The server doesn't encrypt them either, so the operator backs up and encrypts the store, and lets no other deployment reach it. A server running on a copy of the database can delete the files.

**"We can fetch an original back from the server."** Uploads can be listed, inspected through their metadata and deleted, but a client cannot download them. Downloads work for files that an agent writes under `/mnt/session/outputs`.

**"`docker compose down -v` is a harmless way to restart."** That command deletes the `files` volume and every file inside it.

**"My shell's API key has nothing to do with the server."** Compose passes the values of `ANTHROPIC_BASE_URL`, `ANTHROPIC_API_KEY` and `ANTHROPIC_AUTH_TOKEN` to the server, which uses them for model calls. Unset all three in the Compose terminal. In that terminal, also export `COMPOSE_PROJECT_NAME` for a custom project name, and list every file in `COMPOSE_FILE` when the stack has extra Compose files.

**"With clients stopped, I can restart immediately."** First confirm from a separate terminal that no session is `running`. Idle sandboxes then need time to save their memory store files, so wait 1 minute longer than `CMA_SANDBOX_MAX_IDLE`, or 2 minutes when that variable is unset.